Default `openssl.cnf` settings should not decide whether an MCP tunnel's CA is acceptable. When deploying Anthropic's Helm chart without programmatic access (MCP tunnels are in research preview on Claude Platform), the operator creates a self-signed CA and spells out its extensions so the certificate requirements are met on any distro. With OpenSSL 1.1.1 or later, `openssl req -x509` and three `-addext` options do this:

```bash
openssl req -x509 -newkey rsa:2048 -nodes \
  -keyout data/ca.key -out data/ca.crt \
  -days 3650 -subj "/CN=mcp-tunnel-ca" \
  -addext "basicConstraints=critical,CA:TRUE" \
  -addext "keyUsage=critical,keyCertSign,cRLSign" \
  -addext "subjectKeyIdentifier=hash"
```